**Can I drop the date and pass `betas=["context-management"]` to get the newest version?**

*Python SDK. Fewer strings to update would be nice.*

No. The date belongs to the name of a Claude API beta, and the name for context editing is `context-management-2025-06-27`. A beta name that isn't valid returns a `400` error of type `invalid_request_error`, so copy the whole string from the feature's documentation. The Python SDK passes each entry in `betas` along in the `anthropic-beta` header:

```python
client = Anthropic()

response = client.beta.messages.create(
    model="claude-opus-5-6",
    max_tokens=1024,
    messages=[{"role": "user", "content": "Summarize this changelog"}],
    betas=["context-management-2025-06-27"],
)
```

Raw HTTP requests follow the same rule: write `anthropic-beta: context-management-2025-06-27` in full, date included.